**The four user roles in ip-legal compared**

Part 0 of the cold-start interview for ip-legal, the intellectual property plugin in Anthropic's claude-for-legal repository, asks who will use the plugin day to day. The chosen role feeds the work-product header on every clearance memo, cease-and-desist (C&D) draft and portfolio memo.

**Option 1: lawyer or legal professional.** This covers attorneys, paralegals, legal ops staff and IP specialists working under attorney oversight.

**Option 2: registered patent agent.** This user is registered to practice before the USPTO but is not a licensed attorney. Marking depends on the matter: outputs on USPTO patent prosecution are marked privileged, while outputs outside USPTO practice are labeled `CONFIDENTIAL — NOT PRIVILEGED` and flagged to go to a supervising attorney before anyone relies on them.

**Option 3: non-lawyer with attorney access.** Every feature stays available, and a one-time message explains two changes. Outputs are framed as research for attorney review instead of verdicts. The plugin also pauses before sending an assertion letter, filing a takedown, filing a mark or making a clearance call, asks whether an attorney has reviewed the step, and prepares a short brief for that attorney.

**Option 4: non-lawyer without regular attorney access.** This user hears the same one-time message as option 3, plus guidance on finding counsel. The skill calls the professional regulator's referral service the fastest starting point: the state bar in the US, the SRA or Bar Standards Board in England & Wales, or the Law Society in Scotland, Northern Ireland, Ireland, Canada or Australia. Its IP-specific suggestions are the ABA IP section and state IP law associations (US), CIPA/ITMA (UK) and, for small businesses, local law school IP clinics.